**What belongs on an error row besides the error?**

*When my grader crashes after Claude has already answered, I log just the case ID and the exception to the eval's errors file. Enough?*

Not quite. The model call completed in that situation, so the error row in your errors sidecar (the file for attempts that failed without a scorable output) should also carry that attempt's `model` and `usage`. The rule applies whenever the call completed.

Then include that usage in whatever spend accounting you do. You were billed for the call even though it produced no score, and billed-but-failed spend is still spend. A total built only from `results.jsonl` would understate what the run cost.